Handling 529 Overloaded (`overloaded_error`) from the Claude API begins with exponential backoff: retry the call, and lengthen the pause after every failure. Beyond that, a developer has three further levers. Requests can go through a queue, they can be spread over a longer period, or they can be sent to a different model. For the last option, Haiku is often less loaded, though "often" is no guarantee that it has capacity at a given moment.